Multiple independent verifiers are Anthropic's suggested next step when one verification pass still lets too many unexploitable findings through. In "Using LLMs to secure source code" (May 27, 2026), verifiers are agents that check whether a vulnerability reported by a discovery agent can actually be exploited. Several of them can examine a finding from different angles or run on different models, and the team then takes the majority vote. The guide also says to consider a separate judge that decides between the results of the discovery agent and the verification agent.